**What Claude learns about your VS Code tabs and terminals**

File paths for workspace files open in tabs, the line numbers currently in view, and the files with unsaved changes reach Claude through `mcp__claude-vscode__getOpenEditors`. Exit codes and the last part of the output of recent commands come through a second tool, `mcp__claude-vscode__getTerminalCommands`, which covers commands started in a workspace folder in terminals you haven't closed. These two names are the ones to write in permission rules for the Claude Code VS Code extension, which supports this lookup from version 2.1.339. Because a terminal can print secrets, the extension masks likely ones, without a guarantee of catching all.